Zero data retention on Claude in Microsoft Foundry is never automatic. For Claude Opus 5.6 or any other Covered Model, 30-day data retention is required, and your account team is who to ask about qualifying for zero data retention. The requestable arrangement, which only eligible customers can get and which Anthropic has to approve, is called Legacy zero data retention (Legacy ZDR).